A solo practitioner wants her reply brief to describe what the other lawyer said at a hearing, yet nobody can locate the exact words. The brief-section-drafter skill, from the litigation-legal plugin in Anthropic's claude-for-legal GitHub repository, gives Claude ways to handle the gap. It can paraphrase without quotation marks, attribute clearly and add a tag:

```
Opposing counsel argued that X [verify against record — Tr. p. __].
```

It can also mark a placeholder:

```
[verify exact quote — record cite pending]
```

What it must never do is fill the gap, because the skill counts an invented quote, even one word, as a fabrication. The reviewer note that accompanies the draft must flag every `[verify exact quote]` in the output, so the practitioner has each open item called out for her.